**I have one retry policy for every key problem. Good enough?**

Been running Claude workloads a while, and I treat "key unavailable" as one state.

**Answer:** Split it in two. On Claude Platform, retry behavior for a workspace with a customer-managed key (CMEK), an encryption key held in your own key management service, depends on the cause.

- **Service can't be reached:** Messages API requests return a 503 with the code `cmek_key_unreachable`, and you can retry them. The Message Batches API retries for you until the key is available or the batch expires.
- **Key revoked or disabled:** requests that failed in the meantime aren't retried after you re-enable the key or restore Anthropic's access.

CMEK is available via Enterprise Frontier Safeguards, which is in beta, or Enterprise Data Controls.